A DevOps engineer runs a long migration with Claude Code's `-p` mode in a pipeline where nobody is around to answer questions. Near the end of the job, some actions stop running, though the job itself carries on.

The cause can be auto mode's classifier request: the conversation has become too long for it, and Claude Code can't compact it on its own. An interactive session falls back to a normal permission prompt. In a `-p` run with no permission host to answer prompts, the action doesn't run unless a PermissionRequest hook allows it, so that hook is how she lets the action through.

If a background subagent in that run requested the action, it can fail instead, with this in its error result:

```text
Agent aborted: auto mode classifier transcript exceeded context window in headless mode
```

The subagent and the run both keep going.